"Why did Anthropic bill us twice in March?" asks the treasurer of a nonprofit, holding two receipts with different amounts. Nobody on staff remembers buying anything.

The nonprofit has a Claude Team plan purchased directly on the web and has enabled usage credits. Every usage credit purchase is charged separately from the subscription and produces its own receipt. One of the treasurer's receipts is for the seats, and the other is for usage credits that were added.

The second receipt does not require anyone to have clicked a button that month. Purchases made automatically by auto-reload get their own receipts, as do credits that an owner adds and usage bundles that an owner buys. The treasurer can log the seat receipt as the subscription and the other as a usage credit purchase, then ask the owners whether one of them or auto-reload triggered it.